**Two things to check when a bucket record won't delete**

A refused delete of Anthropic's record of your Amazon S3 bucket can come from your organization's policy. As long as the policy lists the bucket, Anthropic declines, and removing the bucket from the policy lifts that block. The other thing to look at is whether a Claude workspace is still set to use the bucket. In the Admin API for Enterprise Frontier Safeguards (EFS, in beta), that condition shows as status `active`, and no External Storage delete is accepted while it holds.